The `worker-classification` skill, from the employment-legal plugin in Anthropic's claude-for-legal repository, tells non-lawyers where to look if they need an attorney, solicitor, barrister or other authorised legal professional. It directs them to contact their professional regulator for a referral service. In the US that is the state bar; in England & Wales, the SRA or Bar Standards Board; in Scotland, Northern Ireland, Ireland, Canada or Australia, the Law Society. Elsewhere, the skill points to the jurisdiction's equivalent body.